**The documented surface of the Go SDK and what lies beyond it**

Anthropic's Go library is typed around the documented Claude API: params structs describe what a request may contain, and response structs describe what comes back. The library stays usable when an application needs a parameter or property outside those types.

On the request side, the JSON body can be extended in two ways. One is to call `SetExtraFields` on the params struct. The other is the request option `option.WithJSONSet()`, whose first argument is an sjson path, written in the syntax of the tidwall/sjson library. A path can point below the top level of the body. The following call, written against imaginary `Foo` types, puts `last_name` into the body's `data` object:

```go
client.Foo.New(context.Background(), params, option.WithJSONSet("data.last_name", "Doe"))
```

On the response side, the principle is to set the typed fields aside and read raw JSON as a string. The struct returned by a call such as `client.Messages.New()` gives access to that text, which is how an undocumented property is reached.

A different meaning of "undocumented" matters when choosing which parts of the library to depend on. Some of the SDK's internals are technically public although they were neither intended nor documented for external use. The package generally keeps to Semantic Versioning (SemVer), yet a backward-incompatible change to such internals may be released in a minor version. The same allowance applies to a change that isn't expected to affect the vast majority of users in practice. An application that calls one of those internals can therefore break without any change in the SDK's major version number.